**What the resumed script is allowed to call**

After a pause, a script from Claude Opus 5.6 may need to call `query_database` again. The definitions available to that script, and to the model itself, for the remainder of the turn are the ones on the request that delivered the tool result. The script also can't resume at all unless the code execution tool appears on that request. Both needs are met by repeating the same `tools` array that the original request used. This applies to programmatic tool calling on the Claude API, in which code running under `code_execution_20260120` or a later tool version calls your tools.